A team making an invoice-scanning app in Rust asks Claude to return the vendor, date and total as JSON. They describe that shape twice: once as a Rust struct, and once as a JSON schema typed out by hand. Last week someone added a field to the struct and forgot the schema, and the two copies no longer matched.

The `schemars` feature of the Anthropic Rust SDK fits this problem. It adds JSON schemas derived from your own Rust types, for use with structured outputs on the Claude API. A JSON schema is a description of the shape that a piece of JSON must have, and deriving it from the struct leaves the team one definition to maintain.

`schemars` is a Cargo feature, an optional part of the `anthropic` crate that you turn on by name:

```bash
cargo add anthropic --features schemars
```

The SDK is currently in beta.